When you want Claude Code to ask for approval more or less often partway through a session, you don't need to start over. Press Shift+Tab if you are in the CLI, go to the mode indicator if you are in VS Code, or use the mode selector if you are in Desktop, and the switch applies to the running session. The control you are changing is the permission mode, the setting that decides what Claude can do without stopping to ask.